A craft brewery's planning agent queries fermentation logs for batch after batch. The developer wants the bulky log output removed over time but needs Claude to keep seeing which batches it already asked about, and was about to write a running list of past queries into the prompt.

The default of tool result clearing on the Claude API already covers this. The `clear_tool_uses_20250919` strategy (context editing, beta header `context-management-2025-06-27`) has an option named `clear_tool_inputs`, which is `false` unless set. In that state only the tool results are cleared, and Claude's original tool calls stay visible with their parameters. The minimal Python configuration is enough:

```python
context_management={"edits": [{"type": "clear_tool_uses_20250919"}]}
```

Adding `"clear_tool_inputs": True` to the edit would clear the call parameters along with the results, which would remove the batch identifiers that the brewery wants to keep in view.